An owner may want reordering to run through a tool that isn't connected or isn't among the named connectors. The route offered is `build-connector`, which looks in the connector directory first, uses Zapier if the tool is not there, and never builds by hand against a raw API. The newly connected tool is then treated as one more optional connector and stays under the same approval gates. This is how the restock skill in Anthropic's Small Business plugin directs Claude, since its listed connectors are tested paths and not a limit.